Omar maintains a webinar registration app and is moving it to a new hosting setup. The address that Zoom sends users back to after they click "Allow" will change slightly, and he wonders whether a close-enough address is fine. It is not. The Zoom plugin's OAuth guide warns that in Zoom User Authorization OAuth this address, the redirect URI, must match exactly, including the trailing slash, the protocol and the port. The value it has to match is the one in the marketplace app configuration.

In the guide's example the URI comes from one environment variable and is used twice, first in the authorization link and again in the token exchange:

```javascript
authURL.searchParams.set('redirect_uri', process.env.ZOOM_REDIRECT_URL);
```

```javascript
redirect_uri: process.env.ZOOM_REDIRECT_URL
```

Omar should compare `ZOOM_REDIRECT_URL` with the configured URI character by character, checking those three parts in particular.